A database developer named Tunde keeps running into the same loop. He asks Claude Code for a schema migration, receives one attempt, runs it himself, finds a mismatch, and reports back by hand.

The fix lies in how he words the request. Claude Code iterates instead of stopping after one attempt when the prompt gives it a way to check its own work. Tunde should ask it to run, test, compare, or verify in the same prompt that asks for the change:

```text
write the migration, run it against the dev database, and confirm the schema matches
```

Three things are requested here: writing the migration, running it against the dev database, and confirming the outcome. With the check included, Claude has a result to examine and can keep working on the migration when the schema does not match.